# Design note: two levels of `type` in Claude Compliance API activities

A loader for `GET /v1/compliance/activities` meets `type` strings at two levels, and its storage should keep them apart.

**Activity level.** Some strings name a whole activity in the response's `data` array. `owned_projects_access_restored` says that access to owned projects was restored, and `parent_organization_centralized_management_enrolled` says that a parent organization was enrolled in centralized management. Both activities include an `actor`.

**Update level.** Other strings name one setting inside the `updates` array of a `ClaudeOrganizationSettingsUpdated` activity. `claude_in_xcode_enabled` covers whether members can use Claude in Xcode. `artifact_motion_record_enabled` covers whether members can record their screen, camera and microphone and add the result to a Motion piece. A search of top-level activity types will not find these updates.

**Proposed tables**

- *Setting changes*: one row per update, with columns for `previous_value` and `current_value`. For the Xcode and Motion settings these are booleans that may be null or absent, so the columns must be nullable.
- *Access restorations*: one row per `OwnedProjectsAccessRestored` activity. The `user_id` column is nullable, because the tagged ID of the member whose access was restored appears only when known.
- *Enrollments*: one row per `ParentOrganizationCentralizedManagementEnrolled` activity, storing the `parent_organization_id` string of the parent organization that was enrolled.
- *Enrollment roles*: one row per entry in the enrollment's `members` array, which lists the members granted parent-organization roles at that time. Each row stores the account's tagged `user_id` and a `role` of `"admin"`, `"owner"` or `"unspecified"`. The array is optional, so an enrollment may produce no rows here.